**Inspecting or removing one stored file**

Given the ID of a file stored with the Claude Files API, a developer may want to look up its details or remove it from the workspace. Deleted files can't be recovered. In the Python SDK, information about a specific file comes from `client.files.retrieve_metadata`, and removal is done with `client.files.delete`:

```python
import anthropic

client = anthropic.Anthropic()
file_id = "file_011CPMxVD3fHLUhvTqtsQA5w"

print(client.files.retrieve_metadata(file_id))  # inspect
client.files.delete(file_id)                    # remove
```